# Code review: team routing in a Claude apps gateway config

This change to `gateway.yaml` aims to send the payments team to its own AWS account by using `groups`, the upstream key that admits only developers in the listed identity provider (IdP) groups. In this deployment the IdP sends the team's group as `payments-eng`.

```yaml
upstreams:
  - name: bedrock-shared
    provider: bedrock
    region: us-east-1
    auth: {}
  - name: bedrock-payments
    provider: bedrock
    region: us-east-1
    auth: {}
    assume_role:
      role_arn: arn:aws:iam::111111111111:role/claude-gateway-bedrock
    groups: [payment-eng]
```

**Order.** `bedrock-shared` has no `groups` list, so everyone can use it. At the top of the file it takes the payments team's requests ahead of their own account. Move it to the end.

**Spelling.** `payment-eng` is missing an `s`. Entries have to match the groups claim exactly as the IdP sends it (`match.groups` reads that claim too). A clean boot proves nothing here, since the gateway doesn't compare entries with the IdP and gives no warning for a wrong name.

**Version.** Confirm that every replica runs Claude Code v2.1.314 or later before merging.

Corrected:

```yaml
upstreams:
  - name: bedrock-payments
    provider: bedrock
    region: us-east-1
    auth: {}
    assume_role:
      role_arn: arn:aws:iam::111111111111:role/claude-gateway-bedrock
    groups: [payments-eng]
  - name: bedrock-shared
    provider: bedrock
    region: us-east-1
    auth: {}
```

**Follow-up.** If the payments account has a model that the shared account lacks, add it to the `models` section under a custom ID mapped to `bedrock-payments` alone. Offering that model's built-in ID as well is risky, because developers outside the team can start on it by default and their requests can fail.